**When is `describe pod` the right tool for an MCP tunnel on Helm?**

*I reach for logs by habit. Are there Claude Enterprise tunnel failures where I should describe the pod instead?*

There are two, and both use this command:

```bash
kubectl -n mcp-tunnel describe pod <pod>
```

One is a Helm install that failed with a hook error where the pod of the `mcp-tunnel-setup` Job never started. Correct what the output names, then run setup again.

The other is a stalled rollout in which a new pod has a status without a fix of its own, meaning anything besides `Init:Error`, `Init:CrashLoopBackOff`, `Init:0/1`, `CreateContainerConfigError`, `Pending`, `CrashLoopBackOff`, or `Running` and not Ready. Correct what the output names, then apply the change.